The "Advanced Plugin Example" is the file `examples/advanced-plugin.md` in the plugin-structure skill, which belongs to the plugin-dev plugin in Anthropic's GitHub repository anthropics/claude-plugins-official. It walks through a made-up Claude Code plugin called enterprise-devops, described as "A complex, enterprise-grade plugin with MCP integration and advanced organization." The file gives the plugin's full directory tree and then the contents of individual files, among them the manifest, the MCP server configuration and a sample command.